**We already cache our prompts on the Claude API. Can I bolt on context editing and treat the cache as unaffected?**

Don't assume that they are independent, because context editing interacts with the prompt cache. Prompt caching reduces cost and latency by caching prompt prefixes. Context editing, a beta feature of the Messages API that needs the `context-management-2025-06-27` header, clears specific content from the conversation history before the prompt reaches Claude: old tool results with `clear_tool_uses_20250919`, or earlier thinking blocks with `clear_thinking_20251015`.

The two features also have different aims. Caching is about the cost and speed of prompt prefixes, while context editing curates what the model receives as the history grows. Review how the edits and the cache interact before you combine them.